Cache diagnostics launched in beta on the Claude API on May 13, 2026 to explain prompt cache misses. A Messages request opted in by passing `diagnostics.previous_message_id` and including the `cache-diagnosis-2026-04-07` beta header. The API then reported a `cache_miss_reason`, which explained where the prompt cache prefix diverged from the previous turn.

```json
{
  "diagnostics": {
    "previous_message_id": "<ID of the previous message>"
  }
}
```